**Q: Can I request a plain scope with no suffix, say `phone:read:room`, for the Zoom Phone endpoints that handle Zoom Rooms?**

No such scope is listed. The Zoom plugin, a partner-built Claude plugin in Anthropic's knowledge-work-plugins repository, includes a granular scopes reference that pairs Zoom API endpoints with OAuth scopes. In it, every Zoom Phone endpoint for Zoom Rooms appears only with `:admin` and `:master` scopes, and none has an unsuffixed form. That holds for adding, getting, updating, listing and removing rooms, and for assigning or removing their phone numbers and calling plans. For your example, "Get a Zoom Room under Zoom Phone license" is given as `phone:read:room:admin` or `phone:read:room:master`. Most Zoom Phone voicemail endpoints differ on this point, since they also list an unsuffixed scope.